**Q: Five-year model, mid-year timing. What exponent does the dcf-model skill use to discount terminal value?**

It uses 4.5. The dcf-model skill from Anthropic's anthropics/financial-services repository brings the terminal value, meaning the value of cash flows beyond the forecast, back to the present by dividing it by one plus WACC (weighted average cost of capital) raised to the final period. That final period accounts for timing. Under the mid-year convention, where cash flows are assumed to occur mid-year, the periods of a 5-year model run from 0.5 to 4.5:

```
PV of Terminal Value = Terminal Value / (1 + WACC)^Final Period

Where Final Period accounts for timing:
5-year model with mid-year convention: Period = 4.5
```